# The shape of an RBAC Role Permission

Claude Enterprise organizations, the only ones with access to the RBAC Roles API, can ask the Claude API what a role allows. The List RBAC Role Permissions endpoint (in the beta API reference) answers with `BetaRBACRolePermission` objects, each of which pairs an action with the thing it applies to.

Three fields make up the object. The `type` field is always `"rbac_role_permission"`. The `action` field is a string that names what the permission grants, and `resource` describes what the permission applies to. An action has to be read together with its resource, because the vocabulary of `action` follows the kind of resource.

The `resource` field is a tagged union: its own `type` names the kind of resource and determines which identifier fields are present. Five kinds exist, namely `organization`, `connector_tool`, `connector_scope`, `connector` and `all_connectors`. An `"organization"` resource identifies its target with `organization_id`, the UUID of the organization. A `"connector"` resource uses `connector_id`, the ID of the connector. An `"all_connectors"` resource consists of its `type` field alone and has no identifier.

```json
{
  "type": "rbac_role_permission",
  "action": "chat",
  "resource": {
    "type": "organization",
    "organization_id": "3c4f5e6d-7a8b-49c0-9d1e-2f3a4b5c6d7e"
  }
}
```

On an `organization` resource like the one above, the action belongs to one of three families. It can be a product-feature entitlement, of which `chat` is an example. It can be an admin-panel permission entitlement, whose names match `permission_*`. Or it can be a blanket capability-access mode, either `capability_access_all` or `capability_access_all_ga`, where a single row stands for many product-feature entitlements.